UST, a global digital transformation company, pairs Claude with human approval steps and audit controls in each industry where it deploys Claude for clients, according to the UST case study on claude.com. Three industries are named, each with its own offering: healthcare with UST CarePath, telecom with UST IntelliOps, and banking with UST FinX. The pairing applies to all three.